**Keeping a PKCE secret safe between authorization and token exchange**

Between sending a user to Zoom for authorization and exchanging the returned code for tokens, an app has to hold on to one secret. Where it goes depends on the platform: iOS apps put it in Keychain, Android apps put it in EncryptedSharedPreferences, and servers put it in the session. That secret is the `code_verifier` of PKCE (Proof Key for Code Exchange), and this storage advice comes from the Zoom plugin's PKCE guide in Anthropic's knowledge-work-plugins repository on GitHub. The server form looks like this:

```javascript
// Store in session (server-side) or secure storage (mobile)
req.session.pkce_verifier = code_verifier;
```